**Q: Our parser throws when a Claude Tag response has a `type` it hasn't seen. Reasonable safeguard or mistake?**

A mistake for several fields. The Claude Tag API (beta, Claude Enterprise organizations only) might add values at any time to the `type` of these objects:

* a guest policy
* a reply mode
* a setting's source
* a Bundle target
* a credential's authentication
* a domain entry's action

A parser that throws would break when a new value appears, even though nothing in your code changed. Have it accept an unrecognized value as a plain string instead of failing. You can still branch on the values you know, provided there is a default path that lets the unfamiliar string through.